**Is the spend cap on a Linked billing app one shared pool for all my customers, or does each customer get their own?**

Each customer has their own. In Linked billing, part of the Claude Platform OAuth beta, a customer's spend cap limits what your app can bill that customer in a month. Customers see it on the approval page under another name, "monthly spend limit."

The rules depend on your app's status in the Claude Console. While it reads **Testing**, **In review**, or **Not approved**, a cap is required on the approval page and $50 USD is the most that anyone can set. After the app is live, with the status **Active**, the cap becomes optional and has no practical maximum.